**My test interrupts a Managed Agents session during a workflow run and asserts an idle event, then a running event. It's flaky. What am I doing wrong?**

The test asserts events that aren't guaranteed. In Claude Managed Agents (beta), a dynamic workflow run paused after an interrupt might not send `workflow_run.status_idle`, and a run that resumes after an interrupt might not send `workflow_run.status_running`. Either one can be missing.

Budget pauses behave differently: each resume after a pause at the session budget sends `workflow_run.status_running` again. For the interrupt case, accept the two events as optional in both the test and your production state machine, and never block while waiting for them. Closing out a run belongs on `workflow_run.status_ended`, which is always its last status event.